**OpenTelemetry destinations in the Anthropic Terraform provider**

The Anthropic Terraform provider, which is in public beta, manages an Anthropic organization as code. Its `anthropic_beta_telemetry_destination` resource represents an OpenTelemetry destination, which combines four things: an OTLP/HTTP endpoint, the request headers sent with every delivery to it, what the exported spans contain, and the workspaces it covers. Each destination belongs to an organization. The spans of a workspace go to every enabled destination that covers that workspace.

Two arguments are required, `endpoint_url` and `workspaces`. The smallest configuration, with an example URL, is:

```terraform
resource "anthropic_beta_telemetry_destination" "example_beta_telemetry_destination" {
  endpoint_url = "https://gateway.example.com"
  workspaces   = { all = {} }
}
```

The `workspaces` argument takes `all`, `include` or `exclude`. With `all`, the destination covers every current and future workspace. With `exclude`, it does the same but skips the listed workspaces. On Claude Platform on AWS, both of these apply to every Region. One configuration can list at most 100 workspaces, and wider coverage needs `all`, or `exclude` with the workspaces to leave out.

Five arguments are optional: `betas`, `display_name`, `headers_wo`, `headers_wo_version` and `traces`. The `display_name` is a human-readable name of 1 to 255 characters. The `traces` argument holds the settings for the traces that the destination receives, and every setting takes its default when it is omitted, as in the configuration above.

The headers that accompany each delivery are set in `headers_wo`, a map of strings marked sensitive and write-only. It typically carries the collector's authentication header, for example `authorization`. The API never returns the values, and a read shows only the names, in `header_names`.